**`at capacity` in the tunnel client's log**

`at capacity` is the string that should be missing when you verify a Claude Enterprise MCP tunnel after a forward proxy setup. The verification command searches the tunnel client's log for it together with `relay authenticated`. If any `at capacity` line turns up, the output differs from a passing result, and the next move is to find your case under "Check the connection" in the tunnel documentation. The rule is the same for Helm and Docker Compose installs.